Chloe runs an MCP server for a support desk. She wants to see which kinds of happenings it can report and to test receiving them, ideally from a browser and from a terminal.

The MCP Events extension (`io.modelcontextprotocol/events`, SEP-3415) covers this, and the MCP Inspector supports it. The extension exists only on the modern protocol era, the 2026-07-28 revision, so two conditions apply: the connection must be modern and the server must advertise the extension. The web client then shows an **Events** tab for listing event types and subscribing by poll, push or webhook. The TUI has an Events pane, and the CLI and mcpdo offer the `events/*` methods. Since the Inspector defaults to `legacy`, Chloe changes Protocol Era in **Server Settings**, or passes `--protocol-era modern` to the CLI or TUI for a single run.